Engineers at a mid-sized company have had success with an AI coding tool, and now sales and operations want access too. The IT lead asked to weigh in looks for how another company framed that decision.

Impel, which builds AI solutions for automotive dealers and OEMs, went through that expansion after its engineers shared what they had been building with Claude Code. Benjy Kest, Impel's Chief of Staff, stated the requirement in Anthropic's customer story: "As a company trusted by thousands of automotive dealers, we needed powerful models without compromising company or customer data."

Kest tied the requirement to dealers' trust, and it had two parts: capable models and protected data. He added that Impel's InfoSec and Legal teams "were particularly impressed with Anthropic." At the time of the story, Impel ran 400-plus Claude Enterprise seats across knowledge work and engineering.